When a Claude Enterprise organization's AI security server keeps failing and the failures are attributable to that server, Anthropic ceases to call it. From then on, all requests follow the failure handling setting, so they are blocked or let through uninspected according to the organization's choice. This state means the Inference hooks circuit breaker has tripped. Automatic reset is possible once verdicts come back from the server.